**Q: So Claude Enterprise is a flat $20 a head each month and that covers everything, right? We'd start with ten people.**

That is mistaken on both counts. Anthropic lists the Claude Enterprise plan at US$20 plus tax per seat per month, billed annually, but usage is charged separately at API rates, based on what the team uses. The seat fee is therefore only part of the bill. A ten-person start also falls short, because the plan has a minimum of 20 seats and requires an annual commitment. Usage limits apply as well. The price shown doesn't include applicable tax, and Anthropic states that price and plans are subject to change at its discretion.